**Review of a teammate's setup notes for a Claude Code project**

A teammate drafted notes on configuring a Claude Code project, in which Claude coordinates work from one conversation and runs each task in a thread. Projects are in public beta on Pro, Max, Ultra, Team, and Enterprise plans. Four lines needed corrections.

> "Set **Coordinator** in **Project settings > General** to pick the model that threads use."

**Coordinator** sets the model for Claude in the project conversation. The model and effort level for new threads come from the **Threads** setting in the same place.

> "To move a running thread to another model, edit the **Threads** setting."

That setting is for new threads. A thread that is already running has its own model picker, which is the control to use. When one upcoming task should use a different model, ask for it in the task, as in "Do this task with a smaller model".

> "Saying 'Run at most two threads at a time' guarantees there will never be a third."

A limit given in the conversation is an instruction Claude keeps to. It is not an enforced setting, so it isn't a hard cap, and the note shouldn't promise one.

> "Repeat your coordination preferences every time you send work."

Repetition isn't needed for cloud threads. Claude saves preferences like these to project memory on its own and follows them in later cloud threads. When a preference has to be worded exactly and applied to every thread from the start, add it to the project instructions, the brief that each new thread begins with.